**Sonnet 5.6 and a dog-training coach**

Owners message a puppy-training coach for months in a single thread. The developer wants older lessons condensed while the owner keeps asking questions, has settled on Claude Sonnet 5.6, and was told only that hosting will be "Bedrock".

Background compaction does the condensing: it is a Messages API beta (header `compact-2026-09-04`) that runs the summary request beside the live conversation. Which Bedrock is meant matters here. Amazon Bedrock (bedrock-runtime) lists Sonnet 5.6, through the InvokeModel API with the beta in the request body. Amazon Bedrock does not list it; its Sonnet entries are Sonnet 5.5 and Sonnet 5. Every other supported platform includes Sonnet 5.6: the Claude API, Claude Platform on AWS, Claude Models on Google Cloud (Google managed), and Microsoft Foundry whether hosted on Anthropic or on Azure.